A property manager has four candidate hero images for the first week of a campaign and wants to compare them next to each other before choosing one.

The social-content-engine skill in Anthropic's small-business plugin tells Claude to present all the Canva designs in one grouped response. According to the skill, a grouped batch triggers Cowork's side-by-side carousel, which renders correctly. Listing each design as a separate block ("Hero 1 / [image] / Hero 2 / [image]") instead produces broken gray "Show Image" placeholders.

Below the carousel, Claude adds a single prompt asking which design to keep. The skill's example reads:

```
Here are 4 hero designs for Week 1. Scroll through the carousel
above and let me know which one to keep.
```